Priya maintains a Model Context Protocol (MCP) server over the Streamable HTTP transport. While testing, she sees a tool argument copied into a request header with raw Chinese characters in it, and she wonders whether to clean it up and carry on.

SEP-2243, the MCP proposal on HTTP header standardization created 2026-02-04, answers this. A server MUST reject requests whose `Mcp-Param-{Name}` headers, the headers that mirror tool parameters, contain invalid characters. Allowed characters are visible ASCII (0x21-0x7E), space and horizontal tab. Carriage return, line feed, the null character and anything above 0x7F are prohibited. A conforming client would have Base64-encoded the value:

```http
Mcp-Param-Greeting: =?base64?SGVsbG8sIOS4lueVjA==?=
```

Priya's server therefore refuses the raw version. SEP-2243 is Final and preserved as a historical record, so she confirms the rule against the current MCP specification, which is authoritative.